# How to list Code Artifacts with the Claude Compliance API

The List Code Artifacts endpoint of Anthropic's Compliance API returns the Artifacts owned by organizations under a parent organization. These steps fetch the first page.

**1. Put the key in the environment.** Store the Compliance API key in a variable named `ANTHROPIC_COMPLIANCE_API_KEY`, so that the command can read it from there.

**2. Send a GET request.** The URL is `https://api.anthropic.com/v1/compliance/apps/code/artifacts`. The basic call has no request body and no query string:

```bash
curl https://api.anthropic.com/v1/compliance/apps/code/artifacts \
    -H 'anthropic-version: 2026-10-21' \
    -H "Authorization: Bearer $ANTHROPIC_COMPLIANCE_API_KEY"
```

Two headers travel with it. The `anthropic-version` header is set to `2026-10-21`. The `Authorization` header carries the key as a bearer token, meaning the word `Bearer` followed by the key. That header is written in double quotes so that the shell expands the variable. Because the call omits `limit`, the default maximum of 20 results applies.

**3. Check the outer shape of the reply.** A 200 response is a JSON object with three top-level fields. The `data` field is an array of Artifact objects, `has_more` is a boolean that says whether `next_page` is set, and `next_page` holds the token for the following page.

**4. Know what is left out.** The list omits Artifacts that were permanently deleted or removed by data retention, and those owned by a child organization that has since been deleted. Artifacts named in a chat message's `artifacts` field are a different resource, downloaded with `GET /v1/compliance/apps/artifacts/{artifact_version_id}/content`.